A developer building a bedtime-story app has a system prompt full of short commands, and Claude follows them without seeming to grasp what the app is for. The fix is to tell Claude why each instruction exists. With current Claude models (Claude 4.6 and later models and Claude Haiku 4.5), the context or motivation behind an instruction gives Claude more information about your goals and helps it deliver more targeted responses.

In place of "Keep sentences short," the developer writes:

```text
These stories are read to four-year-olds who are falling asleep, so keep sentences short enough for a drowsy child to follow.
```

Claude can generalize from the explanation. A bare rule names one behavior, while a stated reason tells Claude about the audience and the purpose, which it can apply beyond the exact wording of the rule.